While tuning a Claude Opus 5.5 agent that upgrades dependencies for a ticketing website, an engineer sees benchmark scores dip at the largest reply allowance and wonders whether extra room hurts.

The figures come from Anthropic's internal repository-task benchmark, at default effort on the Messages API and list prices. With `max_tokens`, the cap on one response, at 16,384, Claude Opus 5.5 had 25% of attempts cut off and solved 57.6% of tasks at $5.38 USD per solved task. At 64,000 it solved 75.6% at the same $5.38 USD. At 128,000 it solved 68.9% at $5.94 USD.

No attempt was cut off at 64,000 or at 128,000, so the cap does not explain the gap between those two results, and each is a single run. The engineer can use 64,000, or 128,000 when one cut-off attempt is costly.